**Naming a position on the page for Claude's browser tools**

To point a browser tool at an exact spot, the Claude Messages API measures from the viewport's edges: `x` counts pixels from the left and `y` counts pixels from the top, and neither can be lower than 0. These viewport pixels share their frame with a full-viewport screenshot, so a position in such a screenshot corresponds to the same position in the viewport. The object that carries the two numbers, tagged with `type: "coordinate"`, is called `BrowserCoordinateTarget`. This value marks the top-left corner:

```json
{ "type": "coordinate", "x": 0, "y": 0 }
```